**Autocomplete shows no sign of the preview feature**

Two volunteers run a chatbot that answers questions about a community garden's planting calendar. They heard about a Claude capability that is open for early testing, but they cannot find a way to reach it from their `client.messages.create()` call.

What they want is a beta feature. The Claude API makes beta features available before general release, so that developers can test new functionality and give early feedback. In the Anthropic TypeScript SDK (`@anthropic-ai/sdk`), the place to look is the `beta` property of the client: the call becomes `client.beta.messages.create()`, with the feature's beta header listed in the `betas` field.

Most beta API features are reachable through `client.beta`, but not every one is. The Claude Platform Features overview lists the availability of all of Claude's capabilities and tools, so the volunteers can check there first.